Directors can sign separate copies of a written consent, and can sign electronically, under this closing language:

```
This Written Consent may be executed in one or more counterparts, each of
which shall be deemed an original and all of which together shall constitute
one and the same instrument. Electronic signatures shall be deemed original
signatures for all purposes.
```

Below it, every required signatory, whether a director or a committee member, gets a separate block showing name, title if applicable, and date. The clause and the blocks close the standard template that Claude adapts under the corporate-legal `/written-consent` skill in Anthropic's claude-for-legal repository.